A florist's courier was dispatched for a delivery that staff had already rejected. The client code starts each dispatch when the helper agent's call event shows up, without looking at anything received earlier.

Event order is the likely cause. In Claude Managed Agents with async tools (beta, header `managed-agents-2026-04-01`), when the developer denies a subagent's call or the server closes it, a copy of the error result appears on the primary thread's stream. That copy can arrive ahead of the call's own event.

The client should remember which calls have results and check before starting any call, skipping one that already has a result. The copy isn't guaranteed: a call might get none if the subagent's thread is archived. A result that the server writes for the call appears on the subagent's stream.